`role_id`, a path parameter of the Claude API's Get Compliance Role endpoint, takes a tagged ID. An example of that format is `rbac_role_abc123`. The endpoint's other path parameter, `org_uuid`, uses a different format: it is the organization's UUID. A request to `GET /v1/compliance/organizations/{org_uuid}/roles/{role_id}` therefore combines two kinds of identifier, although both are passed as strings.